**Q: If Claude Duet's sign-in form hides my password from the model, phishing is basically a non-issue, isn't it?**

No. Anthropic says an agent that signs in for you changes phishing in two ways, and only one of them helps. Claude Duet's sign-in form is designed to keep your password from the model, which makes it harder for a hidden instruction to extract it. The other change is that the form is itself a target, because anything that asks for a password can be imitated. For that reason, the real form appears only inside the Claude app, during a sign-in you asked for.